The "What If the Detective Built This" plugin, by Lex in the Claude marketplace, produces what its listing calls a "plain-verdict review." The trigger is a request from the user: when someone asks to have "the Detective" take a look, the plugin delivers that review. This sits alongside its broader purpose of working out what actually happened before anyone acts on a result.